A document controller would rather skip the long chat reply. He asks for the defect paperwork as a plain text file only, with the approver's name filled in from whoever is logged in.

The `inspection-to-capa` skill in Claude for Manufacturing sets different rules. It tells Claude to print every document it produces in the reply, in full, because a document only on disk has been neither seen nor checked. Saving an additional copy as Word or Excel is fine. A `.txt` file is never used, and a file instead of the reply is not acceptable.

Two related rules apply. A record handed to another skill is saved and summarised, never pasted as raw YAML. The name on an approval is asked for and never taken from the account, so the controller has to supply it.